**Merge or replace? I need to know which one an agent update does to the `multiagent` block.**

Both happen in Claude Managed Agents (beta), and the agent's current type decides which.

When the update moves an agent from `coordinator` to `multiagent_20261001`, it is a replacement. The block you send becomes the whole `multiagent` block, and every setting you left out falls back to its default. A missing `advisor`, for instance, ends up disabled.

When the agent is already on `multiagent_20261001`, an update behaves like a merge across settings: whatever you leave out holds on to its stored value. Here a missing `advisor` leaves the advisor in place.

If you're writing a helper for updates, check the agent's current `multiagent.type` first, and send the complete block whenever the type is changing.